**Returns calculations in lbo-model**

The lbo-model skill, in the model-builder agent plugin of Anthropic's anthropics/financial-services GitHub repository, sets four rules for returns in a leveraged buyout (LBO) model. Cash flows must carry correct signs, with the investment negative and proceeds positive. Excel's `XIRR` function needs corresponding dates. Excel's `IRR` function, for internal rate of return, should be given cash flows in consecutive periods. The multiple called MOIC is defined as:

```
MOIC = Total Proceeds / Total Investment
```